Once the host stops touching the file passed to `--hold-idle-file`, a held session on a Claude Code self-hosted runner isn't released immediately. Three minutes pass from the final `touch` until the hold expires, and up to roughly a minute later the runner lets the session go. The log entry marking this is `idle release no longer held`. This behavior applies to Claude Code v2.1.311 and later in self-hosted environments, the public beta for Team and Enterprise plans that runs cloud sessions inside your network.